**Matching a frontend to a design: add tools before adding thinking**

Suppose an agent must reproduce a user interface visually, or interpret a dense diagram. Relying on thinking alone is one option, but supplying tools is the more cost-effective one. The useful tools let the model analyze iteratively, crop, and check its own output visually. Claude Opus 5 shows its strongest vision results with that setup, across chart, document and diagram understanding as well as UI and frontend replication.